The name `mcp-proxy` refers to the proxy that belongs to a Claude Enterprise MCP tunnel stack. It is a different thing from the HTTP forward proxy that your network runs. Anthropic and `mcp-proxy` share a second TLS session, and MCP requests and responses travel in it. That session sits inside the connection that the forward proxy inspects, so TLS inspection doesn't let the forward proxy read MCP requests or responses.